Back-fill in the Claude for Manufacturing plugin stores a record for each production day that the first run's exports cover, so the dashboard's trend opens with history. A day is fully covered only when the planning, production output and downtime exports each hold that day and each export's window runs past the end of the day. A day that is only partly covered is still written, but as `data_complete: false` with its gaps named, so the trend shows a gap for it rather than a low day.